A platform engineer's workstation setup script passes the first time and stops with an error on every rerun, at the line that switches on a Claude Code plugin. His workaround is to ignore all errors on that line, which hides real failures too.

The exit code is expected. `claude plugin enable` on a plugin already enabled at the resolved scope prints `Plugin "formatter" is already enabled` and exits `1`. Likewise, `claude plugin disable` prints `Plugin "formatter" is already disabled` and exits `1` for a plugin that is already off.

Adding `--json` to the enable call makes that case distinguishable. The result object on the last line of stdout then carries `"failureCode": "already_in_goal_state"` and `"alreadyInGoalState": true`, which a script can treat as success:

```bash
result=$(claude plugin enable formatter --json | tail -n 1)
case "$result" in
  *already_in_goal_state*) echo "formatter was already on" ;;
esac
```